The above-level extension quality test appears in the science reference of the `k12-lesson-differentiation` skill, in Anthropic's anthropics/k12-teacher-skills repository. Every extension written for above-level students must answer one question: "what new thinking does this require that the at-level student isn't already doing?" The test rejects an extension that is more of the same investigation, a longer worksheet, or a notation swap only.